Sessions of Claude Code running behind a Claude apps gateway gained one more field in their attribution block with version 2.1.299, released October 14, 2026. Administrators who want the block gone from Claude Desktop's Code tab could, from that release, edit the gateway's `code` policy and add a variable to its `env`. The variable that drops the block, there and in gateway sessions generally, is `CLAUDE_CODE_ATTRIBUTION_HEADER=0`.